Even an answer of two lines left room for savings in Anthropic's August 2026 triage test on Claude Sonnet 5 (20 issues, prompt caching on). The baseline instruction, sent along with "Be concise.", was:

```text
4. Finish with exactly two lines: LABEL: <one of: bug-confirmed, needs-more-info, duplicate-candidate, feature-request, upstream-issue, perf, ui-polish> SUMMARY: <one or two sentences for the engineering team>
```

Swapping it for a tighter format lowered output tokens by 39% and run cost by 13% on unrounded means; the rounded costs, $0.57 and $0.49, give 14%. The tighter format was one line shaped as `DECISION | LABEL | REASON`, with the reason held to one clause under 15 words.